**`$.env.set` results in Claude Code mods**

`$.env.set`, which a Claude Code mod uses to set or unset a variable, had its result changed in version 2.1.301 on October 15, 2026. It resolves with one of two shapes:

- `{}` once the variable is set or unset
- `{ deny }` when the write is not made, with `deny` saying why